**Which Docusign tools concern users and accounts**

For users, three tool names appear at the top of the tool list on a contract management plugin's Claude marketplace page: `getUserInfo`, `getUser` and `getUsers`. For the account there is one, `getAccount`, which comes directly after them. Together these make up the four user and account tools of the Docusign plugin for Claude.